A principal investigator (PI) who works in the natural sciences, mathematics, computer science, engineering or a related field may want a discounted route to Claude for the lab. If that person, or someone holding an equivalent role, is based at an accredited university or a nonprofit research institute, they are eligible to apply for Anthropic's Claude Team plan for scientists. Three kinds of organization are pointed elsewhere: industry R&D teams, contract research organizations and for-profit companies, all of which Anthropic refers to the Team and Enterprise plans.